`claude self-hosted-runner orchestrator` is the Claude Code subcommand behind on-demand runners in self-hosted environments (public beta on Team and Enterprise plans). It polls Anthropic for sessions that are queued and have no runner available. For each such session it invokes your `spawn-runner` hook, which boots one runner, the process that executes a cloud session inside your network. The alternative scaling approach is a fixed fleet, a static set of runner replicas.